Tool use is the wrong fit for two kinds of Claude API workload. One is anything Claude can answer from training alone: summarization, translation and general-knowledge questions need no tool round trip. The other is one-shot Q&A without side effects, where there is no operation to run and therefore no job for a tool. Tools exist for tasks that text cannot accomplish, such as fetching external data or performing an action.